A support engineer at an online bike shop runs an agent that spawns several threads within one session. He wants to see all of them, inspect one closely, and then archive it.

The Claude Managed Agents beta Sessions API has an endpoint for each step:

```
GET  /v1/sessions/{session_id}/threads
GET  /v1/sessions/{session_id}/threads/{thread_id}
POST /v1/sessions/{session_id}/threads/{thread_id}/archive
```

The first, List Session Threads, lists the session's threads. The second, Get Session Thread, retrieves a single thread by its `thread_id`. The third, Archive Session Thread, is a `POST` to the thread's path with `/archive` appended. He takes care to include `/threads/{thread_id}`, because `POST /v1/sessions/{session_id}/archive` is a different endpoint, Archive Session, which targets the session rather than a thread.